**`helm template` for `kubectl apply` installs of a Claude Enterprise MCP tunnel**

`helm template` renders the tunnel chart to `rendered.yaml` for a Claude Enterprise MCP tunnel that is managed with `kubectl apply`. Edit `values.yaml`, run the command from the directory that holds that file with the chart version and digest that you verified, and then deploy the output with `kubectl apply` or with Kustomize. The commands use the default name `mcp-tunnel`.

```bash
helm template mcp-tunnel \
  oci://us-docker.pkg.dev/anthropic-public-registry/charts/tunnel:<chart-version>@<chart-digest> \
  -n mcp-tunnel \
  -f values.yaml > rendered.yaml
kubectl apply -f rendered.yaml
```